Thousands of scanned maps from a university archive sit on Claude Platform, and a research assistant wants to walk through all of them. She tried asking for page 2, then page 3, by number, as she would on a website.

List Files (`GET /v1/files`) in the Claude API's beta Files API paginates with cursors. Each response includes `next_page`, an opaque string that she passes back unchanged as the `page` query parameter. Page cursors are prefixed `page_`. When `next_page` is null, there are no more results and her loop should end.

```bash
curl "https://api.anthropic.com/v1/files?page=$NEXT_PAGE" \
    -H 'anthropic-version: 2026-10-21' \
    -H "Authorization: Bearer $ANTHROPIC_API_KEY"
```

Here `$NEXT_PAGE` holds the `next_page` value from the previous response. The `page` parameter is mutually exclusive with `ids[]`, the filter for specific file IDs.